**The `overloaded_error` streaming event**

An `overloaded_error` event can appear in a Claude API stream during periods of high usage. In a non-streaming context, the same condition would normally correspond to HTTP status code 529. This mapping comes from a reference answer in the evaluation set of the Claude Cookbook guide "Retrieval augmented generation", which Anthropic published on July 2, 2024.